A clinical professor returning from a semester away remembers that the legal-clinic plugin, Claude for Law School Clinics in Anthropic's claude-for-legal GitHub repository, had one skill for writing clients letters in simple wording. She wants to point her new students to it and finds that it can't be called.

That skill, `plain-language-letters`, is deprecated. During the plugin's v2 rebuild it was split into two more focused skills, and the old file remains only as a redirect for migration. Its header marks it as something users don't invoke:

```yaml
name: plain-language-letters
user-invocable: false
```

She should teach her students the two replacements: `/client-letter` for routine correspondence and `/status client` for substantive updates. The full workflows are in the SKILL.md file of each replacement skill.